When the role that migrates the PostgreSQL database differs from the role your self-hosted Claude Managed Agents servers connect with, the migration can grant the servers' role its privileges each time `migrate` runs. To get this, name the servers' role in the configuration. On Kubernetes, the place for it is `migrate.grantTo` in the Helm chart. Elsewhere, it is `store.migrate_grant_to` or the variable `CMA_STORE__MIGRATE_GRANT_TO`, which applies to `store.backend: postgres` only.